**Q: What should actually go in the prompt when one model reviews another model's code?**

Claude Academy's Claude with Amazon Bedrock course builds this in a Python model grader called `grade_by_model(test_case, output)`. Its prompt casts the model as an expert code reviewer, inserts the task from `test_case["task"]`, presents `output` as the solution, and requests a JSON object with four fields:

```python
eval_prompt = f"""
You are an expert code reviewer. Evaluate this AI-generated solution.

Task: {test_case["task"]}
Solution: {output}

Provide your evaluation as a structured JSON object with:
- "strengths": An array of 1-3 key strengths
- "weaknesses": An array of 1-3 key areas for improvement
- "reasoning": A concise explanation of your assessment
- "score": A number between 1-10
"""
```

The two arrays hold one to three items each, and the score sits beside a concise explanation.